# Troubleshooting: a repository-synced plugin is broken and can't be reverted

**Applies to:** Claude Team and Enterprise organizations, in the plugin settings under **Organization settings** that control claude.ai and Cowork.

**Symptom.** A bad change reached members through a plugin that syncs from a repository, and you can't revert to an earlier version.

**Cause.** **Revert to this version**, found in a version's menu under **Version history**, works for items the organization uploads, where confirming it gives members the older version and moves the **Current** marker. Reverting isn't available for synced items.

**Fix.** Correct the plugin in the repository and push to the default branch. Then go to **Marketplaces**, the list of repositories and catalogs your plugins come from, open the plugin's marketplace, and select **Re-sync**. The button may read **Check for updates** instead; select that if so.

**Containment until the fix lands.** Change the plugin's availability to **Not available**. Members no longer see it, and Claude stops loading it for them, including those who had already installed it. Two cases need extra changes:

* If the plugin's folder sits inside another plugin's folder, set that outer plugin to **Not available** as well.
* On Enterprise, a user group can have its own **Group access…** value, which replaces the organization-wide setting for that group's members. Set every group with such a value for this plugin to **Not available**.

Once the fix has synced, restore the previous availability.

**What to avoid.** Don't select **Delete source** on the marketplace to take the plugin out of circulation for a while. That action permanently deletes all of the marketplace's plugins for every member.